"Introduction to agent skills" is a Claude Academy course about using skills with Claude Code. It shows how to teach Claude Code your standards once, in the form of skills, so that Claude Code then applies those standards consistently. The course has 6 lessons and takes 1 hour to complete.